**Q: The findings draft from Claude Cowork is decent, but it doesn't read like our team's reports, and I never know which parts to double-check. Any fixes?**

There's one fix for each problem. For format and tone, put an example you like into the working folder (the study folder you gave Claude access to, where the transcripts live). Claude matches your structure and voice from it. For review, append this line to your synthesis prompt:

```
flag anything you're not confident about
```

The flags show you where to look first when you go through the draft. You can use both together: the example shapes how the findings doc is written, and the added instruction directs your checking afterward.